**Procurement is asking what terms cover Resumable Messages and where it's offered. Also, can we skip the beta header when calling Claude through a cloud provider?**

You can't skip it: requests on cloud platforms send the beta header `resumption-2026-10-08` too.

Resumable Messages is in beta on the Claude API, Amazon Bedrock (not AWS GovCloud, and only through InvokeModel on `bedrock-runtime`), Claude Platform on AWS, Claude Models on Google Cloud in both the Anthropic managed and Google managed forms, and Microsoft Foundry.

As a beta feature, it's provided under your agreement with Anthropic, such as the Commercial Terms of Service, and under the Beta Services section of the Service Specific Terms.